**When an experiment contradicts what my below-level kids expected, they get confused. Does the `k12-lesson-differentiation` skill smooth that over so they don't get stuck?**

No, it keeps that moment in the lesson. Rule R3 of the skill's science reference, in anthropics/k12-teacher-skills, uses the term "sensemaking conflict" for the cognitive conflict between a student's prior conception and what the student observes, and it calls that conflict non-negotiable. Claude is told not to smooth it over for below-level students. The students are instead helped to name the conflict with this frame: "I thought ____ but I observed ____. Now I think ____."